"Do we have to connect any accounts before launch?" asks an engineer at a language-tutoring startup. The app serves partner schools from two places, Claude Platform on AWS and Claude Models on Google Cloud (Anthropic managed), and the team wants each request to identify its school.

Identifying the school is the job of a user profile ID, which attributes a request to an end customer. On these two platforms there is nothing to link first, provided the user profiles were created in the startup's organization on the same platform that receives the request. Profiles made in the Claude Platform on AWS organization can be sent to Claude Platform on AWS with no link, and the same holds for the Anthropic-managed Google Cloud organization.

The condition matters. If another organization created the profiles, this exemption doesn't cover them. Amazon Bedrock and the Google-managed offering differ too: they require linked accounts or projects.